Guiding AI coding agents with established engineering principles and laws is the stated purpose of one plugin in the Claude marketplace. Its listing says that the guidance covers code reviews, testing, performance and security, as well as refactoring, debugging, implementation and architecture. The listing also calls the skill comprehensive and language-agnostic, meaning that it is not tied to a single programming language. Kasadara Technology Solutions makes this plugin, and its name is Codetenet.